**Mixing 1-hour and 5-minute cache lifetimes in one prompt**

A Claude API prompt can hold one block that should stay cached for an hour and another that needs only 5 minutes. The hour-long entry must sit earlier in the prompt than every 5-minute entry, because longer lifetimes go first. Assigning a lifetime, or TTL, to a particular block is done on that block, through an explicit `cache_control` marker with `ttl: "1h"` or the default.

```json
"content": [
  {"type": "text", "text": "<first: 1-hour block>", "cache_control": {"type": "ephemeral", "ttl": "1h"}},
  {"type": "text", "text": "<second: 5-minute block>", "cache_control": {"type": "ephemeral"}}
]
```